Ingrid is a field surveyor whose measurement software lives on her laptop. She copies its output into Claude by hand and would like Claude to use the tool directly. The software has no public address, so there is no server URL to enter.

A desktop extension fits this case. It is a local MCP (Model Context Protocol) server packaged with MCPB (MCP Bundles) that runs on her own device inside Claude Desktop. Extensions are meant for times when Claude needs local tools without an internet dependency, or a custom integration with an internal tool. A connector added by URL is the other route, suited to internet-hosted services and public APIs, and Claude must be able to reach that server from the public internet.

Ingrid can install an extension in the Claude desktop app while signed in to claude.ai, provided her organization hasn't turned extensions off or limited them to others.